**The Zoom OAuth access token's lifetime**

The Zoom OAuth access token used by the Zoom plugin's MCP (Model Context Protocol) connector expires after about 1 hour, according to the plugin's OAuth setup guide. It is renewed through a refresh flow. In that flow the `refresh_token` is exchanged for two new values: a new `access_token` and a replacement `refresh_token`, so the refresh token changes along with the access token.